Walking between lecture halls, a nursing student wants Claude to quiz her on drug classes, but typing a long request while weaving through a crowded corridor keeps producing typos. Dictation in Claude for iOS or Android lets her speak the request and send it as text. The sequence is short. She opens the Claude app and starts a new chat. On the right side of the chat input field is a microphone icon, which she taps. If she has never dictated before, the app first has her select a preferred language. She then says her prompt aloud and taps the arrow icon to send it. The spoken request appears as written text in the chat window, and Claude's quiz questions come back as text too.